A design studio's administrator raised the monthly allowance for the whole illustration team, yet one illustrator, Tomas, still has his old, smaller amount. Months earlier he had been given a limit of his own.

The studio uses Claude Enterprise with usage-based billing, where spend limits follow a fixed precedence. An individual limit always overrides a group limit, regardless of which is higher. Tomas's personal limit therefore wins over the team's larger one, and it would equally win if it were the larger of the two. Changing the group's figure again won't affect him while his individual limit exists.

Above both sits the org-wide limit, which remains the hard ceiling: neither a generous group limit nor a generous individual limit gets past it. Group limits, which are per user and monthly, are set in Organization settings > Usage on the "By group/tier" tab.